**What does a review from the Claude Cookbooks review-pr command look like? I'd like to copy the layout for my team.**

The `review-pr` slash command in anthropics/claude-cookbooks uses this skeleton:

```
## PR Review

**Recommendation**: APPROVE | REQUEST_CHANGES | COMMENT

### Summary

### Actionable Feedback (N items)

### Detailed Review

#### Code Quality
#### Security
#### Suggestions
#### Positive Notes
```

The Recommendation is one of the three listed values. The Summary gives a 1-2 sentence overview of what the PR does, and Actionable Feedback is a checklist of issues or required changes. Under Detailed Review, Code Quality covers patterns, readability and maintainability, Security holds any security considerations, Suggestions lists optional improvements, and Positive Notes records what was done well.